**PHP `middleware` for sending `X-Api-Key`**

The `middleware` entry in the `requestOptions` of `Anthropic\Client` can move the API key back to `X-Api-Key` for a proxy or gateway. The Anthropic PHP SDK release for Claude API version `2026-10-21` otherwise sends it as `Authorization: Bearer`. Don't use the client's `extraHeaders` for this. A request's own `extraHeaders` replace the client's, and every endpoint under `$client->beta` that needs a beta header has them.

```php
use Anthropic\Client;
use Psr\Http\Message\RequestInterface;
use Psr\Http\Message\ResponseInterface;

$sendXApiKey = fn (RequestInterface $request, callable $next): ResponseInterface => $next(
    $request->withoutHeader('Authorization')->withHeader('X-Api-Key', $apiKey)
);

$client = new Client(apiKey: $apiKey, requestOptions: ['middleware' => [$sendXApiKey]]);
```